**Commercial Customers collection: server location and government requests**

The Anthropic Privacy Center's Commercial Customers collection, at privacy.claude.com, has an article titled "Where are your servers located? Do you host your models on EU servers?" It also has one titled "What is Anthropic's policy for handling governmental requests for user information?" Both are part of the collection's coverage of the API, the Console, and the Team and Enterprise plans.